**`batches.create(requests)`: input and return value in Rust**

`batches.create` starts a new batch in Claude's Message Batches API from the Anthropic Rust SDK. Its argument is a collection of `BatchCreateRequest` values, each being one request with its own `custom_id`, and an array works. Awaiting the call returns the batch. Save the batch's `id`, since a batch can take up to 24 hours.

```rust
let batches = client.messages().batches();
let mut batch = batches.create(requests).await?;
println!("Created {}", batch.id); // store it
```